Building a recurring report on Claude spending means accounting for how fresh the data is, how wide a date range may be and what limits apply to time buckets. It also means using the credentials specified for the organization's type and platform, plus a beta header. With those in place, usage and cost data can be queried by dimensions and filters. Anyone starting from the legacy reports has a migration table to follow. All of this belongs to Claude Platform's Usage and Cost Analytics API.